A graduate student in ecology asks Claude Code to reorganize his analysis scripts, then leaves for lunch. When he returns, almost nothing has happened: the session is waiting for him to approve a change to a file. He wonders whether something is broken.

Nothing is broken. Claude Code's default permissions are, in Anthropic's words, "purposefully conservative": every file write and every bash command asks for approval. Anthropic calls this a safe default, and it also names the cost. A developer can't kick off a large task and walk away, because Claude requests frequent human approvals along the way. The student can stay nearby and answer the prompts. He can also use auto mode, which Anthropic introduced on March 24, 2026 for running longer tasks with fewer interruptions, and which Anthropic recommends using in isolated environments.